**Self-test: Claude Platform cost profiling**

**1. A colleague has exact input and output token counts for an application on the Claude API. Name two costs those counts leave hidden.**

Requests that set a parameter billed at a premium, with `speed` and `inference_geo` as examples, and responses that end in `stop_reason: "refusal"`. A profile built by reading the request code checks for each.

**2. True or false: a refused request can be dropped from the estimate because it was not fulfilled.**

False. Some refusals are billed. When a meaningful share of responses carry `stop_reason: "refusal"`, estimate their cost as a line item of its own.

**3. In Managed Agents, an agent starts dynamic workflow runs. What starts the agents inside a run, and why does that matter for cost?**

The workflow that the agent wrote starts them, and those agents consume tokens. The spending logic therefore lives partly in something the developer did not author.

**4. You plan to trim that agent's configuration. What comes first, and is it free?**

Read the workflow before touching the agent or the application code. It is not free: the read is a paid model call and needs approval like other paid calls in the review.

**5. An application generates product descriptions overnight with one ordinary request each. Which two output facts and which timing question belong in the profile?**

Record the length of the visible responses and the `max_tokens` setting. Then ask whether a user is waiting on each response. Here nobody is, so the work is a candidate for batch processing.